**Which `ant` CLI release brought claude-opus-4-7?**

*Question:* Pinned to `ant` 1.1.0 on a build box. Which version added claude-opus-4-7?

*Answer:* Version 1.2.0 of Anthropic's `ant` CLI (anthropics/anthropic-cli), released on 2026-04-16, added API support for the claude-opus-4-7 model. Your 1.1.0 build dates from 2026-04-09, a week earlier, so it predates that support. The same 1.2.0 release delivered two other API additions along with the model: token budgets and `user_profiles`. Moving the build box up to 1.2.0 therefore covers claude-opus-4-7, token budgets and `user_profiles` in a single upgrade.